**`claude plugin validate` and paths that contain `..`**

`claude plugin validate`, run on a Claude Code marketplace directory, checks each plugin entry in `.claude-plugin/marketplace.json` and reports an entry as invalid when its relative `source` contains `..`. The message begins with `Path contains ".."` and goes on to show the offending path. For the `source` value `./../plugins/my-first-plugin`, the command and the start of its message are:

```bash
claude plugin validate ./my-marketplace
```

```text
Path contains "..": ./../plugins/my-first-plugin
```